**Two tools writing to one file**

Custom tools that append to the same file or update the same counter can collide when their calls overlap. A Claude Managed Agents client should expect that overlap, because it runs slow tools in the background and calls can be in progress simultaneously. Anything the tools have in common needs protection in the client's code, for example a lock around the shared resource. The condition that brings this about is a session with async tools, under which the agent keeps working without waiting for results.